"Should we add history trimming and helper agents too?" asks a developer whose recipe app converts a dish to a different number of servings. Each job on the Claude API calls one small unit-conversion tool and ends a turn later.

For this workload the answer is no. Agent-loop hygiene covers four levers: context editing (clearing old tool uses or thinking), compaction (server-side summarize-and-continue), client-side pruning (collapsing bulky tool results to one-line extracts) and subagents (nested loops that return one line). They exist to stop long loops from compounding, and they are relevant only when a cost profile shows deep loops in which bulky results pile up. A loop this short never triggers them, which makes the extra machinery pure overhead.

The developer can revisit the question if a later profile of the app shows deep loops with heavy accumulating results.